Chrome DevTools, New Relic, and Datadog are the traditional profiling tools named in Anthropic's October 6, 2025 article "Optimize code performance quickly." Developers use them to identify where an application spends its time by examining flame graphs and CPU hotspots. Anthropic notes a limit to this approach: the tools show where time is spent, but they do not explain why the code is inefficient.